**Approving the same action in every task**

Marcus, an operations coordinator, uses Cowork to update tickets through a connector and has to approve it again and again. "Allow for all tasks" is grayed out. His administrator confirms that both his Claude Enterprise custom role and the organization-wide tool policy are at "Always allow."

Cowork has a separate organization setting named Allow "Always allow" for connector tools. It gates write-capable connector tools and is off by default. Until it's turned on, "Allow for all tasks" stays grayed out regardless of role grants and tool policies, and previously saved always-allow preferences aren't honored. Turning on that setting is the step the organization is missing.

Read-only tools are exempt only when the connector annotates them as read-only. Most custom connectors don't, so a lookup tool on an in-house connector can show the same grayed-out option.